**Design note: a switch for dynamic workflows in a deploy script**

Our deploy script manages a Claude Managed Agents agent (beta) through `agents.update()`. We want a switch that turns dynamic workflows, the agent's ability to start runs of many agents, off and on. The setting is the `workflows` member of the agent's `multiagent_20261001` block.

**The off path** sends this body. We ruled out `workflows: null`, since `null` restores the default and workflows are enabled by default.

```json
{
  "multiagent": {
    "type": "multiagent_20261001",
    "workflows": {"type": "disabled"}
  }
}
```

**Routine deploys** leave `multiagent` out of the request. The stored block survives such an update intact, so a prompt edit can't flip the switch. Once disabled, workflows stay disabled until an update enables them.

**The on path** changes the member's `type` from `disabled` to `enabled`. A change of a member's type replaces that member whole, with no merge against stored values. The script therefore keeps `inline_agents` and `predefined_agents` in version control and sends both along with the new type.

**The block's own type** never changes in routine use. An update that changes the type of `multiagent` replaces the full block, so the script treats that as a migration and sends the complete configuration.

**Tool names** are checked before the on path runs. An agent holding a custom tool named `ant__...` accepts an update only if it includes `tools` and none of those names use `ant__`. When the script finds such a tool, it puts the renamed tool into the same request that enables workflows.